**Q: A teammate says `checkJacksonVersionCompatibility` is a harmless way to silence the Jackson error from the Anthropic Java SDK. True?**

Not quite. That setting, available on `AnthropicOkHttpClient` and `AnthropicOkHttpClientAsync`, lets you disable the runtime check that throws when the SDK detects an incompatible version of Jackson, the JSON library it depends on. It is intended for one situation: the SDK threw the exception, and you are certain your Jackson version is actually compatible.

Turning the check off carries a warning. There is no guarantee that the SDK works correctly once the version check is disabled. If you aren't sure about your version, compare it with the compatible range, which is Jackson 2.13.4 or higher.